An analyst's web app shows previews of the files that an agent writes in its working directory. Some long reports stop mid-sentence in the preview, and the developer can't tell whether the file or the preview is incomplete.

The TypeScript Agent SDK's `readFile()` returns an `SDKControlReadFileResponse` that settles the question:

```typescript
type SDKControlReadFileResponse = {
  contents: string;
  absPath: string;
  truncated?: boolean;
  encoding?: 'base64';
  lossy?: boolean;
};
```

`contents` holds the file text. If the developer requested `encoding: 'base64'`, it holds base64 data instead, and the response's `encoding` field is `'base64'`. `absPath` is the resolved absolute path. `truncated` is set when the file was longer than the `maxBytes` cap and the contents were cut at that limit, so the preview can add a "file continues" notice whenever `truncated` is set.